# Reading one messages response, field by field

A Compliance Access Key with the `read:compliance_user_data` scope fetches the transcript of a local session, meaning a session that ran on a user's machine. The Compliance API offers this endpoint to Claude Enterprise organizations only, with some product coverage in beta.

```bash
curl --fail-with-body -sS \
  "https://api.anthropic.com/v1/compliance/apps/sessions/local/clls_01HxKpLmNoPqRsTuVwXyZaBc/messages" \
  -H "x-api-key: $ANTHROPIC_COMPLIANCE_ACCESS_KEY" \
  -H "anthropic-version: 2026-10-21"
```

Three top-level fields come back.

**`session`** is an envelope of type `compliance_local_session`. Among its fields is `tags`, for example `{"cost_code": "CC-4410"}`, formatted like a chat's `tags` object and also returned by the list and retrieve endpoints. The value reflects whatever tags were sent with the session's latest retained Claude API call, so an edit stays invisible until the session makes another call. An empty `{}` has several possible causes, including these: the latest call carried no tags, it was made in a claude.ai project, the organization is not eligible for tags, or the organization uses a customer-managed encryption key. If the tags cannot be read, the whole request fails with 503, and you retry with backoff.

**`data`** is a paginated array of `compliance_local_session_message` objects. One of them may be a stand-in rather than something the user typed. These are its relevant fields:

```json
{
  "role": "user",
  "provenance": { "type": "synthetic_marker" },
  "content": [
    { "type": "text", "text": "[system prompt content not shown]", "truncated": true }
  ]
}
```

This marker replaces the system prompt, which is never returned. Expect it once per session in the normal case, and not at all when a session has no available content. Thinking blocks, tool definitions, and MCP server configuration are absent from the transcript as well.

**`next_page`** holds the pagination cursor, or `null` at the end.